Half an hour of scrolling through the properties of `AnthropicClient` has turned up no switch for verbose output. The developer of a crossword clue generator only wants to see, in his application's log, each call that goes out to the Claude API.

He won't find the switch, because the Anthropic C# SDK has no logging option. Logging is done with middleware instead, in two steps:

1. Write a middleware that does the logging, using `Handler.Create()`.
2. Set that middleware in the `Handlers` property when creating the client.

The timing of the second step matters for how the code is organized. `Handlers` is set at client creation, so the logging middleware belongs next to the code that constructs the `AnthropicClient`, not beside each individual call such as `client.Messages.Create`.